**A Ruby service and a Rust tool editing the same rules**

Two programs at a weather data startup edit Claude's web access rules: a Ruby back office and a Rust command-line tool. Both were modeled on a Python script, and the field names copied from it don't all carry over.

The rules are domain entries in a Claude Tag Bundle, updated through the Claude Tag API, a beta for Claude Enterprise organizations only. An update takes `match`, which selects requests, `action`, which allows or blocks them, or both. Some SDKs rename these fields:

| API field | SDK names |
| --- | --- |
| `match` | C#, Go: `Match`; Rust: `request_match` |
| `action` | C#, Go: `Action` |
| `ports` | C#, Go: `Ports` |
| `methods` | C#, Go: `Methods`; Ruby: `http_methods` |
| `path_patterns` | C#, Go: `PathPatterns`; Java, PHP: `pathPatterns` |

The Ruby code therefore needs `http_methods`, and the Rust code needs `request_match`.